**Producing the image that moves session files**

Before self-hosted Claude Managed Agents on Kubernetes can copy session files for the Files API (preview), you have to build and push one more image. Change into the top directory of the archive that matches your running release, reuse the `$REGISTRY`, `$TAG`, and `$PLATFORM` settings from the other image builds, and run:

```bash
docker buildx build --platform "$PLATFORM" -f kubernetes/filesync/Dockerfile -t "$REGISTRY/cma-filesync:$TAG" --push .
```

The pushed image is named `cma-filesync` and carries the tag in `$TAG`.